Firmware scripts for a smart-aquarium controller need a coding helper, and the maker behind them works entirely from a terminal with no SDK installed. She wants one command that defines the helper and hands back something she can refer to later.

Creating an agent in Claude Managed Agents (beta `managed-agents-2026-04-01`) does that. The request is a `POST` to `/v1/agents` with `name`, `model` and `tools`:

```bash
HEADERS=(
  -H "Content-Type: application/json"
  -H "x-api-key: $ANTHROPIC_API_KEY"
  -H "anthropic-version: 2026-10-21"
  -H "anthropic-beta: managed-agents-2026-04-01"
)

curl -X POST https://api.anthropic.com/v1/agents \
  "${HEADERS[@]}" \
  -d '{
    "name": "Coding Assistant",
    "model": "claude-opus-5-6",
    "tools": [
      {
        "type": "agent_toolset_20260401",
        "default_config": { "permission_policy": { "type": "auto" } },
        "configs": [
          { "name": "web_fetch", "enabled": false },
          { "name": "web_search", "enabled": false }
        ]
      }
    ]
  }'
# -> { "id": "agent_abc123", ... }
```

The returned `id` is what a session later receives in its `agent` field. This definition turns both web tools off and uses the `auto` policy, under which a tool call can pause for approval.